Among the key capabilities of the Atlassian MCP plugin, which connects Claude Code to Atlassian Cloud, are one for reading and one for writing. On the reading side, it searches and summarizes content across Jira, Compass and Confluence. On the writing side, it creates issues and pages from requests phrased in natural language.